**Q: Surely the Claude 3 Model Card stops at Claude 3 and has nothing on 3.5? I was going to skip it.**

It goes further than the title suggests. The Claude 3 Model Card, at https://www.anthropic.com/claude-3-model-card, is Anthropic's detailed documentation of the Claude 3 models, and it includes the latest 3.5 addendum. If that addendum is what you're after, this model card is where to get it. The Claude Platform "Model cards" page has no separate entry titled as an addendum. It does list a different document with 3.5 in its name, the Claude Haiku 3.5 and Sonnet 3.5 System Card, which gives detailed documentation of those two models.